When planning request volume for a Claude Enterprise export of sessions from users' machines, only one limit matters: the shared Compliance API rate limit. The additional request budget imposed on remote session endpoints plays no part. A key with the `read:compliance_user_data` scope can list session metadata, fetch one session's metadata, and fetch one session's transcript. Those three jobs belong, in order, to the local session endpoints `GET /v1/compliance/apps/sessions/local`, `GET /v1/compliance/apps/sessions/local/{session_id}`, and `GET /v1/compliance/apps/sessions/local/{session_id}/messages`.